# Troubleshooting: Claude Code is heading the wrong way

**Symptom:** Claude Code is partway through a response, and it has clearly misread the request.

**Stop it first.** Press **Esc** once. Claude is interrupted mid-response, and you can type again, so a correction can go in without waiting for the reply to finish.

**Look at what happened.** Press **Ctrl + O** to expand the display to the verbose, full transcript view. Each tool call appears in the transcript. A tool is a capability Claude can invoke, such as reading a file, editing or running bash. The transcript therefore shows exactly what Claude did before you stepped in.

**Roll back if a correction is not enough.** Press **Esc** twice in a row (Esc, Esc). The double press opens the rewind/checkpoint menu, where you can return to an earlier point in the session. A session is one run of `claude` in a directory, from launch to exit.

**Related symptom: Claude Code quit unexpectedly.** Check whether you pressed **Ctrl + C** with nothing typed. That key has two outcomes:

| State of the prompt | Result of Ctrl + C |
| --- | --- |
| It contains input | The current input is cancelled |
| It is empty | Claude Code exits |

The shortcut for interrupting a response is Esc. If you did exit by accident, the `/resume` command reopens a previous session so that you can continue where you left off.

These bindings can differ slightly between terminals and IDEs.